# Briefing: Reading Shopify Orders as Early Sentiment

**Subject.** The review-reputation skill, part of Anthropic's Small Business plugin, treats patterns in a business's Shopify orders as a reading of customer sentiment. The guidance appears in the skill's reference file `churn-signals.md`.

**Rationale.** According to the skill, behavior leads reviews by weeks. Reading order behavior early is described as the only chance to fix a problem before it becomes public.

**Patterns worth surfacing.** The skill names four:

1. **Fulfillment time drifting up** across a period. Claude is to compare the window under review with the prior window and report both numbers.
2. **Repeat refunds against one product or one date range.** The skill's interpretation is direct: "Three refunds on the same SKU is a product problem, not three unhappy people." A SKU here identifies a single product.
3. **Partial or split shipments rising.** These matter because they generate "where is the rest of my order" contacts a week or two later.
4. **First-order customers who never came back,** expressed as a share of the window.

**Limit on interpretation.** The skill tells Claude to report what the data shows and nothing beyond it. Refund reasons are the named case. A cluster of refunds on one product can be flagged from the order records, but if the data does not record why the money was returned, Claude is to say that the reasons are unavailable. It is not to infer why people asked for their money back.